Six-fingered grips, severed wrists, floating hands, mismatched eyes, distorted mouths, two earrings on one ear and props passing through hands are routine output from image-edit models, Nano Banana included, in the account of the QuickDesign skill, whose example plan names `nano-banana-2`. To avoid spending the user's attention on such images, Claude opens each render with the Read tool ahead of any approval request and redoes a clearly broken one straight away, with no question asked, for roughly 12 credits. The skill, found in anthropics/claude-plugins-community, calls this step the hallucination self-check.